The facebook-ads-conversion-qa skill is included in Facebook Ads Optimizer - Automations.app, a Claude marketplace plugin. It reviews Meta Pixel and CAPI (Conversions API) event coverage, duplicate events, diagnostics, purchase values and measurement discrepancies. One condition applies to its work: the skill is to use owner-provided evidence only.